At a market research agency, an agent spends long stretches cleaning survey data on self-hosted Claude Managed Agents, deployed with Docker Compose. The operator has edited one value in `.env` after a rollback and plans to apply it at midday, reasoning that such a small change can't interrupt anyone.

The edit restores `CMA_SANDBOX_WORKSPACE_KEEP`, the limit for idle cleanup, which deletes a session's `/workspace` files after a set idle time. Applying it takes this command in the running release's Compose directory:

```bash
docker compose up --build -d
```

That command stops running sandboxes, so it would affect the survey jobs in progress. Wait until no session is running before you run it. The operator should also have copied any files to keep, since sessions already past the limit can lose their `/workspace` files within minutes of it being applied.